`"google_cloud"` as the `platform` value targets Claude Models on Google Cloud (Anthropic managed) in the Anthropic Terraform provider, and two more arguments must accompany it: `google_cloud_project` and `workspace_id`. For the workspace you have three options. Use the Default Workspace, create one in the Claude Console, or create one with the `anthropic_workspace` resource in a separate Terraform configuration.

```hcl
provider "anthropic" {
  platform             = "google_cloud"
  google_cloud_project = "my-project-id"
  workspace_id         = "wrkspc_01AbCdEf23GhIj"
}
```